A QA engineer keeps taking screenshots of a desktop application and describing each click to Claude, wishing it could look at the screen and operate the app itself. For members on custom roles in a Claude Enterprise organization, the capability that allows this is Computer use, which is in beta. It lets Claude see the screen and use the apps the user allows.

Computer use is available in Chat and Cowork unified (the new experience combining chat and Cowork) and in Claude Code, specifically the Code tab in Claude Desktop and the terminal on a Mac. The engineer asks an admin to grant Computer use (beta) on the Capabilities tab of a role assigned to his group. It is rolling out to organizations gradually, so his organization may not have it yet.